A dashboard that shows a Zoom meeting's details and then follows the meeting live needs both a REST lookup and a stream of event notifications. The Zoom plugin in the `anthropics/knowledge-work-plugins` repository (directory `partner-built/zoom-plugin`) covers the lookup with its `zoom-rest-api` skill and the real-time updates with its `webhooks` skill. Both are chained in one Node.js program written with Express, axios and crypto, the Meeting Dashboard Integration, found under "Complete Integration Example" in the use case "Meeting Details with Event Subscription".

```javascript
/**
 * Complete example: Meeting Dashboard Integration
 * 
 * Skills used:
 * 1. zoom-rest-api - Get meeting details
 * 2. webhooks - Real-time event updates
 */
```